**Worked example: tracing errors to a retired Claude model**

Suppose that, after June 15, 2026, a developer finds that every request an application sends to the Claude API is failing. The application's configuration names the model with this model ID, the string that tells the Claude API which model a request is for:

```
claude-opus-4-20250514
```

The first step is to identify the model. That ID belongs to Claude Opus 4, one of two models whose retirement Anthropic announced on June 15, 2026. The other was Claude Sonnet 4, whose ID is `claude-sonnet-4-20250514`.

Next, the developer matches the symptom to the announcement. Anthropic stated that all requests to these two models on the Claude API return an error. The failures therefore fit the retirement, and an application configured with `claude-sonnet-4-20250514` would fail in the same way.

The fix follows from Anthropic's instruction that any application still calling either model needs a different model ID. The developer replaces the retired ID wherever the application uses it.

Now change one detail: the person making the calls is a researcher whose work depends on Claude Opus 4 itself. For that case, Anthropic's June 15, 2026 notice said researchers can ask for continued access to the retired Claude Sonnet 4 and Claude Opus 4 through the External Researcher Access Program. The notice framed this access as something a researcher asks for.